Priya Raman is scripting calls to a remote Model Context Protocol (MCP) server from a test harness. Her HTTP library advertises only JSON as an acceptable reply format, and she wants her POSTs to conform to the Streamable HTTP transport in MCP revision 2026-07-28.

The client MUST send an `Accept` header that lists both `application/json` and `text/event-stream` as supported content types:

```
POST /mcp
Accept: application/json, text/event-stream
```

Both values matter because the server answers a request with either a single JSON object or a Server-Sent Events stream. That header is not the whole requirement: the client MUST also include MCP's request metadata headers on each POST request, so Priya's harness has to add those as well. One gap applies to notifications. Revision 2026-07-28 does not define header requirements for notification POSTs.